**Not on Kubernetes. Does that mean per-session sandboxes are off the table for self-hosted Claude Managed Agents?**

Kubernetes is only one of three routes. With self-hosted sandboxes, in beta for Claude Managed Agents, you can launch a separate sandbox for each session using any of these:

- the SDK poller
- a spawn script
- the Helm chart on Kubernetes

Without a cluster, the SDK poller and the spawn script are the two to look at. The underlying model stays the same: a `self_hosted` environment is a work queue, Anthropic enqueues each session that targets it as a work item, and a worker on your infrastructure claims the item and runs the tool calls that Claude requests. Running one sandbox per session sits alongside two other patterns, an always-on worker and webhook-triggered workers.